**Someone disabled the key version that encrypts our EFS bucket in Google Cloud. How do I recover?**

Run `gcloud kms keys versions enable` on the disabled key version. If that version is scheduled for destruction, run `restore` first and enable it afterward. This fix applies to a customer-owned Cloud Storage bucket used for Enterprise Frontier Safeguards (EFS, in beta).

A disabled key version is one of three failures that you can repair yourself. The other two are changed grants or settings, fixed by applying the setup again with the same values, and a deleted custom role, fixed with `gcloud iam roles undelete` within 7 days. For any other failure, contact your Anthropic account team.